Ingrid built a Claude skill for formatting quarterly summaries. Two colleagues want it today, and her manager would like the entire company to have it eventually. An administrator checking what is allowed has two settings to read in the Claude Compliance API.

The call is `GET /v1/compliance/organizations/{organization_id}/settings`. In the response, `skill_sharing_enabled` reports whether members can share skills and plugins with specific people, which covers the two colleagues. `org_wide_skill_sharing_enabled` reports whether members can share skills with the whole organization.

One rule takes precedence for the company-wide case. If the response contains `claude_ai_skill_publish_policy`, the administrator should use that setting instead of `org_wide_skill_sharing_enabled`. A script should therefore look for the publish policy first and fall back to the boolean only when the policy is absent.